**Q: Common Room call prep: minimum input?**

The company name. In the call-prep skill of the Common Room plugin, the company name is required and attendee names are optional. When a `~~calendar` connector is available, the skill has Claude search upcoming meetings with the named company to surface attendee names, the meeting time and any notes or agenda, filling gaps in what you provided. If there are no attendee names and no calendar match either, the skill has Claude ask: "Who will be on the call from [Company]? I can research each attendee to make your prep more useful."